**Briefing: why Syracuse University picked Anthropic**

**Background.** Syracuse University gave Claude to all of its students, faculty and staff, 30,000 people, in a rollout that ran over two years. It was led by Jeff Rubin, Senior Vice President and Chief Digital Officer, who explained the choice of vendor in a Claude Enterprise customer Q&A that Anthropic published.

**Stated reasons.** Rubin named two. The first was the quality of Anthropic's models. The second, which he called perhaps more important, was "mission alignment with higher education." He pointed to Anthropic's high ethical standard, its safety and its values, and said these match what the university wants to do. He added that Syracuse understands Anthropic is a corporation, but that its conduct to date was impressive and distinguished it in the marketplace.

**The working relationship.** In Rubin's account, Anthropic regarded Syracuse from the beginning as a partner, not a customer. That mattered to him because the university believes it is on the leading edge of implementing AI and wanted a company that would listen and align its offerings with the university's evolving needs.

**His example.** Rubin's team told Anthropic that it needed help with Claude Code quotas at an enterprise scale, since at that point there was no way to set spending limits for individuals. Rubin said Syracuse was in a beta program within a week and implemented it immediately. He offered the episode as the difference between being seen as a partner and being seen as a customer.